If this is the first install of your MCP tunnel in Claude Enterprise and setup turned down your certificate authority (CA) as not usable, you go back to certificate setup once you have a new CA. Open the instructions for your deployment method, Helm or Docker Compose, and work through them again using the new CA. The part to redo is the one titled **Your own CA**.